**Resending the question as a fallback for broken Claude streams**

Offering to resend the user's question is the fallback for a streamed Claude Messages API reply that could not be recovered. It applies in two cases: the app was unable to resume the interrupted reply, or the resumed stream did not finish. When the `stop_reason` was `refusal`, meaning Claude declined to respond, the app should also clear the text from the screen. The resume step that comes before this fallback works for text only, on Claude 4.6 and later models.